**I'm new to Claude Managed Agents and writing Ruby. What does the call that defines an agent look like?**

Call `client.beta.agents.create` with a name, a model, a system prompt and tools. The agent it returns is reusable and versioned, and it carries an `id` and a `version` for later use when starting sessions.

```ruby
require "anthropic"
client = Anthropic::Client.new

agent = client.beta.agents.create(
  name: "Coding Assistant",
  model: :"claude-opus-5-6",
  system_: "You are a helpful coding assistant.",
  tools: [
    {
      type: "agent_toolset_20260401",
      default_config: {permission_policy: {type: "auto"}},
      configs: [
        {name: "web_fetch", enabled: false},
        {name: "web_search", enabled: false}
      ]
    }
  ]
)
```

Two Ruby details matter here. The model is written as a Symbol, `:"claude-opus-5-6"`. The system prompt keyword is `system_:` with a trailing underscore, which the Ruby SDK uses so that it doesn't shadow `Kernel#system`. Store the agent ID and reuse it, and keep the create call out of your request path.